Old pods may still be handling traffic for your Claude Enterprise MCP tunnel while the new pods from a Helm change fail to come up. That service lasts only until the old pods restart. The limit is why this state, a stalled rollout, needs correcting right away. Begin with a new pod's status, such as `Pending` or `CrashLoopBackOff`, which points to the fix.